**Side effect of the advisor brevity line**

With the advisor tool (`advisor_20260301`, beta on the Claude Messages API), this user-message line shortens the guidance an advisor model gives the executor model:

```text
(Advisor: please keep your guidance under 80 words. I need a focused starting point, not a comprehensive plan.)
```

In Anthropic's testing the line also increased how often the executor consulted the advisor. Total cost still fell, because the additional consults were each shorter. Pairing the line with system-prompt guidance on when to call the advisor gives the strongest cost-versus-quality tradeoff.